**Once our group has a pooled budget in Claude, individual limits stop mattering, right?**

No, individual limits still apply. With a pooled budget, which is the single monthly amount a group shares on a Claude Enterprise account, every request counts against two things: the member's own limit and the pool. A member stops in either of two cases. The first is that their own limit runs out, even if the pool still has budget left. The second is that every pooled budget they can use is used up, even if their own limit has room. A member with access to more than one pool is stopped on the pool side only when all of them are spent.